**Addressing a request for Zoom events, files or hubs**

A request that lists events, uploads an events file or lists hubs needs two pieces: a base URL and an endpoint path. The paths for these three resources share the prefix `/zoom_events`, as in `/zoom_events/events`, `/zoom_events/files` and `/zoom_events/hubs`. The base they attach to is the following:

```
https://api.zoom.us/v2
```

Both values are recorded for the Zoom Events API in `events.md`, a reference file of the partner-built Zoom plugin in Anthropic's `knowledge-work-plugins` GitHub repository.